A hiking app streams trail briefings from Claude. In one test the text stops halfway, and the spinner keeps turning well past the app's 30-second limit before an error finally shows.

That limit was set with `timeout`, and in the Anthropic TypeScript SDK `timeout` doesn't end a stream that has started. For streaming requests and file downloads, it covers only the wait for the response headers. Once a stream is under way, `streamIdleTimeout` applies: by default the stream fails after 5 minutes with no data. The option takes milliseconds, or `null` for no limit, and can be set on the client or on a request.

```typescript
const client = new Anthropic({
  timeout: 30 * 1000, // wait for headers
  streamIdleTimeout: 45 * 1000 // silence allowed after the stream starts
});
```

Now a briefing that goes quiet for 45 seconds fails, while one that keeps delivering data continues.